Proxies, firewalls with path rules, and model gateways have their own upgrade steps in self-hosted Claude Managed Agents. A deployment on 0.16.0 or earlier that has any of the three must follow those steps before it upgrades, and also before it changes a proxy. Skipping them has two possible costs: requests can fail, and sessions can lose files.